A student on a design course is about to add Snap's AR helper to Claude on his laptop. He wonders whether it matters what is running when he installs it, and whether his older copy of the editor will do.

It does matter. The Claude marketplace listing for the Lens Studio extension carries a notice marked important: "Launch Lens Studio 5.15 or later before installing this extension." The reason given is that the extension requires an active Lens Studio session to connect properly. So the order is fixed. He checks that his Lens Studio version is 5.15 or newer, opens the application so a session is running, and only then installs the extension. Lens Studio is the tool used to make Lenses, the AR effects for Snapchat and Spectacles, and the extension helps build, debug and generate them.